A freelance developer runs an agent on a laptop that watches a shared calendar through a Model Context Protocol (MCP) server. Each time the lid closes, changes made in the meantime never reach the agent, and after reconnecting nothing indicates that anything was missed.

That is how MCP's existing notifications behave. They arrive only on an open `subscriptions/listen` stream, so a client that isn't connected receives nothing. They also have no cursor (a marker of position in the stream), so whatever happens during a disconnect is lost and the client can't tell.

MCP Events, an official extension in Beta, is built for this gap. Each event comes with a cursor that the client stores and resubscribes with; a server that can't serve from that position answers `truncated: true`. The poll (`events/poll`) and webhook (`events/subscribe`) delivery modes need no live connection. Replay is optional per event type: one without history returns `cursor: null`.